A tabletop-game rules advisor writes its own recap whenever a chat grows long, then resends the last few turns with their reasoning attached. On a model with preserved thinking, meaning one that checks earlier thinking blocks against the conversation that produced them, that reasoning fails the check, because the home-made recap replaced the messages it followed.

Claude Platform's answer is compaction and preserved thinking. The API writes the summary, and the check accepts that swap, so thinking in the kept turns can stay valid. It stays valid when compaction runs on a model with preserved thinking, the kept turns directly follow the summarized messages unchanged, and `system` and `tools` stay the same.

The developer should plan around its status: it is a beta feature, offered only on select models, and reached through the Messages API with the `compact-2026-09-04` beta header. Model support varies by platform.